**Failure notifications in a dynamic workflow**

A failure notification appears when a stage of a Claude Code dynamic workflow fails mid-run, for example when an agent exhausts its structured-output retries. In the Python Agent SDK, a logger that prints each `TaskNotificationMessage` status shows it as `[Failed]`. Claude typically relaunches the workflow afterward. Agents that had already completed return cached results, so the second attempt mostly redoes the failed stage. The retry still consumes tokens, so expect the run's cost to rise accordingly.

```python
if isinstance(msg, TaskNotificationMessage):
    print(f"[{msg.status.capitalize()}] {msg.summary}")
```